**So with UKG Anywhere, Claude can tell me my vacation balance, but I can't actually file a request through it, correct?**

That belief is mistaken. The Time Off & Accruals skill in the UKG Anywhere plugin, `time-off-skill`, requests time off as well as answering leave questions in UKG. It submits PTO, vacation or sick requests. Checking balances is part of its job, and it can also check the status of a request. The skill reviews accrual history too, meaning how leave was earned or used, so you can look back at what made up your balance before submitting a new request.